**Q: We brief our deal lead on a regular schedule. How does Anthropic's deal-team-summary skill handle the repeat briefs so they don't all look alike?**

For a recurring brief, one on the cadence set in the corporate-legal plugin's `CLAUDE.md`, the deal-team-summary skill (anthropics/claude-for-legal) tells Claude to lead with deltas, meaning what changed. It lists four kinds: new findings since the last brief, findings upgraded or downgraded in severity, findings resolved, and coverage movement. A resolved finding might be one where consent was obtained or the issue was clarified away.

The skill's reasoning is that deal leads care more about movement than state. Its own illustration is that "Still 12 yellows" is less useful than "2 new yellows, 3 resolved."